**I've been hunting through the Agent SDK options for a gateway or proxy URL setting and can't find one. What's it called?**

There isn't one to find: the Agent SDK has no gateway-specific options. It spawns a Claude Code process and passes environment variables to it, so you reach an LLM gateway, your organization's proxy to the model provider, by setting variables such as `ANTHROPIC_BASE_URL` and `ANTHROPIC_AUTH_TOKEN`. Set them in the parent environment that the process inherits, or pass them through the SDK's `env` option.

That option works differently per language. In TypeScript, `options.env` replaces the whole environment, so spread `process.env` into it to keep your gateway variables. In Python, `ClaudeAgentOptions(env=...)` merges over the inherited environment, and parent variables carry through.